Fantasy football managers want lineup advice before kickoff, and the developer of one advice bot has been rephrasing instructions by hand, sending a few test questions and judging speed by feel. His Claude model and effort level are decided. Only the prompt text is open.

`/claude-api hillclimb`, with the goal "Cut latency", replaces that guesswork. It tries alternative wordings against the project's eval, the set of test tasks that scores answer quality, so a faster wording is checked for quality too.

It depends on an eval that can be run. This developer's informal questions aren't one, so that gap comes first, and `/claude-api build-eval` builds an eval. Within `/claude-api latency-optimize` the order is the same: the missing eval is raised, the workflow explains where wording can and can't shorten the wait in his code, and hillclimb is offered once.